The tres-onboarding skill in the TRES Finance plugin for Claude Code has a narrow trigger. It is meant to run only when the user explicitly wants the full onboarding pipeline for a new entity, customer or account. Matching requests include "onboard a new entity", "set up a new account in TRES" and "run the full onboarding flow". Individual tasks are not supposed to start it, because those have their own dedicated skills.